A vice president who signs off on junior staff's models has been told that a faulty scenario switch is now fixed. He would like to confirm it himself rather than take the repair on trust.

The DCF Model Troubleshooting Guide supplies a direct test. It comes with the dcf-model skill of the model-builder agent plugin in Anthropic's GitHub repository anthropics/financial-services, and it deals with discounted cash flow (DCF) spreadsheets. The switch in question is the case selector, a cell that should contain 1, 2, or 3. The guide says: "Test by manually changing the selector cell and verifying projection values update".

The vice president types a different case number into the selector cell and watches the projection values. If they do not update, the guide's other checks apply: the INDEX/OFFSET formulas must reference the correct row range and selector cell, and the selector needs absolute references such as `$B$6`.